An insurance-quote web service already traces its own request handling. Its developer opens the trace for a slow quote and wants to see the Claude request as part of that same picture, nested under the step that triggered it.

With OpenTelemetry tracing, a span is a timed record of one operation, and spans nest. To connect Claude API spans to an application's traces, the Anthropic SDK is called from inside one of the application's own spans. The result has three levels: the application span contains the SDK span, and the SDK span contains the API span.

In Java, being inside a span means making it current around the call:

```java
Span span = tracer.spanBuilder("build_quote").startSpan();
try (Scope scope = span.makeCurrent()) {
    // call the Anthropic Java SDK here
} finally {
    span.end();
}
```

In this trace, `build_quote` is the outermost of the three spans.